A vendor sells a product that has Claude add docstrings and README files to customers' repositories. One customer buys Claude through AWS, another through Google Cloud and a third through Microsoft. The vendor's architect asks whether direct file editing can be offered to all three.

The text editor tool, which lets Claude view, create and edit files through the Messages API, covers these cases. It is available with stable status on the Claude API, Amazon Bedrock, Amazon Bedrock (bedrock-runtime), Claude Platform on AWS, Claude Models on Google Cloud (Anthropic managed), Claude Models on Google Cloud (Google managed) and Microsoft Foundry.

The AWS customer thus has three listed options, and the Google Cloud customer can use either the Anthropic managed or the Google managed offering. Because this is a client-side tool, the file operations run in the developer's own environment.